# Briefing: Credentials for the Federation Endpoints of Anthropic's Organization API

**Main point.** An Admin API key does not work for the federation endpoints of Anthropic's beta Organization API. The endpoints for federation issuers, federation rules and federation rule workspaces all require an OAuth access token that carries the `org:admin` scope.

**Where the token comes from.** There are two sources. One is this login command:

```
ant auth login --scope org:admin
```

The other is a workload identity federation (WIF) rule.

**Issuer calls affected.** Creating, listing and getting federation issuers each need the `org:admin` token. A `POST` to the collection path creates an issuer, a `GET` on that path lists issuers, and a `GET` with an ID returns one issuer.

```
POST /v1/organizations/federation_issuers
GET /v1/organizations/federation_issuers
GET /v1/organizations/federation_issuers/{federation_issuer_id}
```

**Rule calls affected.** Federation rules have a matching set of three endpoints, and the same credential requirement applies. In order, the requests below create a rule, list rules and get a single rule.

```
POST /v1/organizations/federation_rules
GET /v1/organizations/federation_rules
GET /v1/organizations/federation_rules/{federation_rule_id}
```

**Read-only calls are included.** The requirement covers the `GET` endpoints as well as those that create resources. A script that only lists federation issuers, or only fetches one federation rule by `federation_rule_id`, still has to present an OAuth access token with the `org:admin` scope.